**Why continuing a truncated answer depends on Resumable Messages**

Truncation at `max_tokens` leaves a Claude Messages API response unfinished, and the usual remedy is to show Claude its own partial answer and ask for the rest. In the Python SDK, with `claude-opus-5-6`, the technique looks like this:

```python
def get_complete_response(client, prompt, max_attempts=3):
    messages = [{"role": "user", "content": prompt}]
    full_response = ""

    for _ in range(max_attempts):
        response = client.messages.create(
            model="claude-opus-5-6", messages=messages, max_tokens=4096
        )

        full_response += next(
            (block.text for block in response.content if block.type == "text"), ""
        )

        if response.stop_reason != "max_tokens":
            break

        messages = [
            {"role": "user", "content": prompt},
            {"role": "assistant", "content": full_response},
            {"role": "user", "content": "Please continue from where you left off."},
        ]

    return full_response
```

Each retry carries three messages: the original prompt, the accumulated text in the `assistant` role, and the request to continue. Only the stop reason `max_tokens` triggers a retry. Any other value, whether `end_turn`, `refusal` or `model_context_window_exceeded`, breaks out of the loop. The function hands back the concatenated string in every case, so an answer that is still truncated after the third attempt is returned with nothing to mark it as incomplete.

The method rests on an assumption: that the text generated before the cutoff is present in `response.content`. Resumable Messages, a beta feature that lets one turn span several requests, break that assumption. When a request enables them, the block that was incomplete at the cutoff is omitted from `content`. The function cannot append text that it never received, so the stitched result can have pieces missing.

The choice therefore follows from how the request is configured. Without Resumable Messages, bounded manual continuation completes the answer. With them enabled, the application drops the stitching loop and follows the feature's own procedure for resuming a turn.